The root certificate authority (CA) of a TLS-intercepting forward proxy must be trusted by every Claude Enterprise MCP tunnel image whose connections that proxy inspects. You add the trust by building your own copy of the image with the CA certificate inside. Doing so has a security cost: the trust lets the forward proxy read tunnel tokens. Limit your builds to the images that your inspection choice calls for, whether you exempt the tunnel client or inspect all connections.